**Two Skills for Cypress Cloud Data: cypress-cloud-cli and cypress-cloud-mcp Compared**

The Cypress plugin for Claude, found in the Claude marketplace, has two skills that work with Cypress Cloud, where test results can be seen. They reach that data by different means, and their descriptions set different conditions for use.

| | cypress-cloud-cli | cypress-cloud-mcp |
|---|---|---|
| Means of access | Runs the cy-cloud CLI (command-line interface) | Uses the tools of the Cypress Cloud MCP server |
| Stated job | Inspecting Cypress Cloud data | Answering questions about recorded Cypress Cloud data |
| Examples of when it is meant to apply | The user mentions Cypress Cloud or cy-cloud | The user asks about Cypress Cloud runs or a run URL |
| Condition named in the description | A mention by the user | The MCP tools are available, and the user asks such a question |

For cypress-cloud-cli, the description spells out what can be inspected: organizations, projects, runs, specs, tests, failure screenshots and Test Replay data.

In the case of cypress-cloud-mcp, the scope is given more broadly as recorded Cypress Cloud data, and the availability condition matters. A question about a run URL is not sufficient alone, because the skill is meant for situations in which the Cypress Cloud MCP tools are also present.

Separately from both skills, the plugin includes a connector named Cypress Cloud. Its listed destination is mcp.cypress.io.

The two skills overlap on runs. A user's question about a Cypress Cloud run fits the description of cypress-cloud-cli because it mentions Cypress Cloud, and it also fits cypress-cloud-mcp when the MCP tools are available.